**Q: A colleague added our design system in her Claude Desktop (3P) settings. I thought that meant the whole team has it now?**

It doesn't. Claude Desktop on third-party (3P) has two kinds of design system, the folder of brand files that Claude follows for designs and slides.

Your colleague's is the kind that lives on one computer. Any user can add one in Settings, but only the person who added it can use it. She updates it by choosing the folder again or by asking Claude.

For the team, an admin sets up an organization design system as a plugin, which reaches all the users that the admin's settings reach. Updating it means publishing a new version and changing the commit in those settings. A user can have both kinds and pick which one Claude uses.